Claude Science in Claude can be used on the web, on desktop, and on mobile. The chats and projects are the same on each of the three. The old Claude Science desktop app, which has since closed, was tied to one place: you used it on the computer or server where it was installed.